**Feature flags and feature flag rules in the Wingify plugin: a comparison**

The Wingify plugin for Claude has 15 tools whose names start with the prefix "fe_". Thirteen of them form two parallel families: seven manage feature flags, and six manage feature flag rules. The same six verbs run through both families.

- **Create:** `fe_create_feature_flag_tool` for flags, `fe_create_feature_flag_rules_tool` for rules.
- **Get:** `fe_get_feature_flag_tool` for flags, `fe_get_feature_flag_rule_tool` for rules.
- **List:** `fe_list_feature_flags_tool` for flags, `fe_list_feature_flag_rules_tool` for rules.
- **Update:** `fe_update_feature_flag_tool` for flags, `fe_update_feature_flag_rule_tool` for rules.
- **Toggle:** `fe_toggle_feature_flag_tool` for flags, `fe_toggle_feature_flag_rules_tool` for rules.
- **Delete:** `fe_delete_feature_flag_tool` for flags, `fe_delete_feature_flag_rule_tool` for rules.

One difference accounts for the unequal counts. The flag family has a second creation tool, `fe_create_feature_flag_with_defaults_tool`, and the rule family has no counterpart to it.

The families also differ in their use of plurals. Among the flag tools, only the list tool uses the plural "flags". Among the rule tools, create, list and toggle use "rules", while get, update and delete use the singular "rule".

Two "fe_" tools stand outside both families. They are `fe_get_fme_metrics_tool` and `fe_list_projects_and_environments_tool`. Each reuses a verb from the pattern above, get and list respectively, but neither has "feature_flag" in its name.